**Hiding injected follow-ups without losing scheduled-run results**

An app on the TypeScript Agent SDK may want to show the reply to a user's prompt and handle SDK-injected follow-up results separately. A filter that discards everything marked `"task-notification"` goes too far if the application declares scheduled runs, because it would discard those runs' results too. In that case the decision to suppress needs more than this one value. The value is `origin.kind` on `SDKResultMessage`, the field to inspect before routing or suppressing any result.